A systems architect is mapping what a new autonomous assistant must connect to at an old commercial bank. The lending, trading and compliance software each seem to speak a different language, and he wants to know where trouble usually appears.

According to Anthropic's article "Building AI agents for financial services", financial institutions typically run on decades-old core banking systems that weren't designed for real-time AI integration. Loan origination systems, trading platforms and compliance databases often use different protocols, data formats and security models. The article lists four places where integration problems show up: core banking platform incompatibilities across vendors, departmental data silos that require cross-system orchestration, legacy mainframe integration, and real-time synchronization needs for time-sensitive trading decisions. He can check his map against each of the four.